Owen owns a bicycle repair shop and would like to learn about automations, though he has never taken a course on AI and cannot tell where a newcomer should begin. The AI School by MakeBox plugin for Claude has a component for people in his position, named school-mentor. It onboards a learner to AI School by MakeBox and then guides them along their personal learning path, so it covers both getting started and continuing afterwards. It is meant for someone who wants to learn to work with AI, Codex, Claude, agents, MCP, SaaS or automations. Owen's interest is on that list, so saying that he wants to learn to work with automations is the kind of request that school-mentor is intended for.